**What pod readiness tells you about a Helm tunnel**

At least one connection must exist before a pod in a Helm install of a Claude Enterprise MCP tunnel becomes Ready, which makes readiness worth checking. A stuck pod is treated as a rollout that doesn't finish. A Ready pod lets you skip capacity troubleshooting for an older `at capacity` line in its `tunnel-client` log. The number to look for is `2/2` in the `READY` column for every pod, printed by:

```bash
kubectl -n mcp-tunnel get pods -l app.kubernetes.io/component=gateway
```

Swap in your install name if it isn't `mcp-tunnel`. Research preview tunnels before release 3.0.0 are excluded.